**I've put a proxy in front of the Claude API for our self-hosted sandboxes. Is that enough to stop data leaving through it?**

Only if two conditions hold together. For self-hosted Claude Managed Agents (beta) sandboxes, the proxy must sit outside each sandbox and forward only that session's calls to the API. You also have to block every other route to the API. With a direct route still open, code in the sandbox can call `api.anthropic.com` using its own Developer API key and reach other servers through features such as the MCP connector.

The NVIDIA OpenShell sandbox example shows the arrangement with a spawn script, the script that launches a sandbox for each claimed work item. It's in the `anthropics/claude-quickstarts` repository at `managed-agents/self-hosted-sandboxes/openshell`.